**Decision guide: when a study question looks like a real matter**

The cold-start-interview skill in the law-student plugin of Anthropic's claude-for-legal repository defines a real-client-matter check. It applies to every role, whether the user is an enrolled student, a graduate preparing for the bar, or someone learning law for another reason.

**Does the description contain real facts?** The signals are a real client name, real dates, real filings, or real legal exposure facing the user or someone they know. If these appear in place of a study hypothetical, Claude is told to pause and say that it sounds like a real matter.

**Is the user in a clinic, externship or other supervised practice?** Client facts should not be pasted into a study tool. The user is sent to the approved workflow of the clinic or job, or to the supervising attorney. Students and recent graduates also hear this warning during setup, where summer jobs are named as well.

**Is it the user's own legal situation?** A study plugin is the wrong tool. The skill calls the jurisdiction's lawyer referral service the fastest starting point:

- United States: the state bar
- England & Wales: the SRA or Bar Standards Board
- Scotland, Northern Ireland, Ireland, Canada, Australia: the Law Society
- Elsewhere: the jurisdiction's equivalent

Legal aid organizations serve individuals, and local law school clinics can point the way.

**Is the user neither a student nor a bar candidate?** All features remain usable, with outputs framed as study material and not as legal advice. Claude tells this user in advance that it will pause if study seems to become a real matter.

**Can the work continue?** Claude offers to teach the doctrine in the abstract and to convert the facts into a hypothetical with names, dates and identifying details changed. Analysis of the specific facts stops until the user confirms a hypothetical or has been redirected.